During rehearsal for a virtual conference, the event producer keeps asking whether automatic speech-to-text is running yet. The engineer beside her wants the Windows app to report that state as it changes.

The Zoom plugin's Windows Meeting SDK captions example, kept in the anthropics/knowledge-work-plugins repository, does this in `onLiveTranscriptionStatus`, which is called when live transcription status changes. It switches on four `SDKLiveTranscriptionStatus` values: stopped, started, user subscribed and connecting. Each case logs one line, so the engineer can tell a connection in progress from a transcription that has started.

```cpp
switch (status) {
    case SDK_LiveTranscription_Status_Stop:
        std::cout << "Live transcription: STOPPED" << std::endl;
        break;
    case SDK_LiveTranscription_Status_Start:
        std::cout << "Live transcription: STARTED" << std::endl;
        break;
    case SDK_LiveTranscription_Status_User_Sub:
        std::cout << "Live transcription: USER SUBSCRIBED" << std::endl;
        break;
    case SDK_LiveTranscription_Status_Connecting:
        std::cout << "Live transcription: CONNECTING" << std::endl;
        break;
}
```